**Follow-up queries on an annual report**

An analyst's tool that sends Claude one annual report with a series of separate questions is doing repeated analysis, and one extra line improves its performance. In the Python request below, where `pdf_data` is the base64-encoded report, that line marks the document for prompt caching:

```python
message = client.messages.create(
    model="claude-opus-5-6",
    max_tokens=1024,
    messages=[
        {
            "role": "user",
            "content": [
                {
                    "type": "document",
                    "source": {"type": "base64", "media_type": "application/pdf", "data": pdf_data},
                    "cache_control": {"type": "ephemeral"},
                },
                {"type": "text", "text": "What does the revenue chart show?"},
            ],
        }
    ],
)
```

The field is `cache_control`, set directly on the `document` block.